**Q: I wrote `stream, err := ...` for streaming Bedrock session events, as I do for the other Go SDK calls, and got an assignment mismatch. Why?**

The streaming method returns one value, not two. In the Anthropic Go SDK, the beta method `client.Beta.Bedrock.Sessions.Events.StreamEvents` streams a session's events from GET /v1/sessions/{session_id}/events/stream. Its only return value is `*ssestream.Stream[anthropic.BetaManagedAgentsStreamBedrockSessionEventsUnion]`, and the signature has no separate `error`. That sets it apart from `List` and `Send` on the same resource, which both return a result and an `error`.

Drop the second variable from your assignment:

```go
// params is an anthropic.BetaBedrockSessionEventStreamParams
stream := client.Beta.Bedrock.Sessions.Events.StreamEvents(ctx, sessionID, params)
```